Ad accounts such as Google Ads, Meta Ads and LinkedIn Ads are one part of a company's marketing setup. Analytics, content channels and marketing memory are three further parts. Linking Claude to all four is the stated job of the Toffu plugin, whose Claude marketplace listing describes them together as the company's marketing stack and notes that ad platforms beyond those three are included.